**Q: What are the different ways to set up AI agents that work together without a boss agent?**

A: Anthropic's "Building Effective AI Agents" guide calls these collaborative multi-agent systems: agents communicate peer to peer, and coordination emerges from their interactions instead of coming from a central supervisor. Its chapter on common architecture patterns names three implementation variations: group chat orchestration, event-driven coordination and blackboard architectures. What separates them is how the agents coordinate and share context. Group chat orchestration relies on a shared conversation thread, event-driven coordination relies on events that act as structured updates, and a blackboard architecture relies on a central knowledge repository that every agent can read from and write to.